**When to use Claude's extended thinking**

Extended thinking, which gives Claude time to reason before it answers, should be adopted on the basis of data. The order of work is to run evaluations first, optimize the prompt next, and consider extended thinking only after that, if accuracy on a complex task is still below what the task needs. This depends on deciding what good looks like in advance. A developer on Amazon Bedrock who knows the required accuracy can tell whether extended thinking earns its cost instead of guessing.